**Q: We have a high-risk device, and I'm curious what the Clinical Trial Protocol skill actually pulls from earlier FDA approvals. How deep does it go?**

For Class III devices only, the Clinical Trial Protocol skill in anthropics/healthcare runs its PMA Research Track, Step 2A.3a (PMA is premarket approval). Claude is told to query the FDA's PMA Database for the device type and extract the following from 3-5 approved PMAs:

- PMA number, device name and manufacturer
- Approval date, prioritizing recent approvals
- Clinical trial design: RCT, single-arm, sample size
- Primary endpoint and success criteria
- Pivotal study requirements: number of trials and duration
- Post-approval conditions, if any

The skill's README warns that the protocols it generates do not substitute for biostatistician review, FDA Pre-Submission meetings or legal review.